Everything in AWS deployed cleanly for a gardening-supply shop's order assistant, yet the final check in the Claude Console reports that Anthropic couldn't run the test. The developer wonders whether to start picking through roles and keys.

The first move is simply to wait. **Test setup** is the check in the **Connect storage** dialog for Enterprise Frontier Safeguards (EFS, in beta) customer-owned storage on Claude Platform, the feature that keeps a workspace's Sealed Safety Data in a bucket in your own cloud account. When it says Anthropic couldn't run the test, run the test again in a few minutes. If the dialog has been closed in the meantime, click **Finish setup** in **Storage destinations** and then **Test setup**.

Should the same message keep coming back, tell your Anthropic account team.